Engineers who want to weigh more design options before settling on one can start from a model they already have and ask Claude for variations. Claude can rate each variation against targets the engineer sets and then write a draft decision memo. This design comparison runs through the Autodesk Fusion connector, which is part of Anthropic's Claude for Manufacturing plugin.